A `memory_version` object is one entry in the `data` array of the beta List Memory Versions endpoint for Claude Managed Agents memory stores on Amazon Bedrock. Its `id` begins with `memver_`, and `memory_id` and `memory_store_id` name the memory and store it belongs to. `created_at` gives the time of the write. The remaining fields are `created_by`, `operation`, `path`, `content`, `content_sha256`, `content_size_bytes`, `redacted_at` and `redacted_by`.

```json
{
  "id": "memver_011CZkZBJq5dWxk9fVLNcPht",
  "content": null,
  "content_sha256": "ba7936d94c84d948a2232088f78228f175df6a8353b2d5bc9228eee5794a0024",
  "content_size_bytes": 28,
  "created_at": "2026-03-15T10:00:00Z",
  "created_by": {
    "session_id": "sesn_011CZkZAtmR3yMPDzynEDxu7",
    "session_thread_id": "sthr_011CZkZVWa6oJjw1rgXZpnBt",
    "tool_use_id": "sevt_011CZkZHLu7fYzm1hXNPeRjv",
    "type": "session_actor"
  },
  "memory_id": "mem_011CZkZ9X2dpNyB6YbtxvB6e",
  "memory_store_id": "memstore_01Wf3kQ8tZxB2mVr7HcJ4aNd",
  "operation": "created",
  "path": "/preferences/formatting.md",
  "redacted_at": null,
  "redacted_by": null,
  "type": "memory_version"
}
```